The PayPal MCP server, a Model Context Protocol connector in the Claude marketplace, lists seven invoice tools:

- `create_invoice`
- `list_invoices`
- `get_invoice`
- `send_invoice`
- `send_invoice_reminder`
- `cancel_sent_invoice`
- `generate_invoice_qr_code`

Invoices have more listed tools than any other area of the connector, which also covers products, disputes, orders, refunds, transactions, shipment tracking and subscriptions.